**Q: We're making a batch of UGC clips through QuickDesign and I noticed it keeps choosing 1080p. Why not 720p to save money?**

It's a deliberate default. The QuickDesign skill lists three resolutions for Seedance 2.0 Reference-to-Video (`seedance-2.0-r2v`): `480p`, `720p` and `1080p`. It agrees that `720p` is meaningfully cheaper, but says that it comes out soft on faces, and for that reason it defaults to `1080p` for all UGC work. To see the exact cost of a clip at the default resolution, the skill's example command is `quickdesign cost seedance-2.0-r2v -d 12 -r 1080p`.